**Q: We're on a Zoom Workplace Pro account. My understanding is that Zoom Mail is already switched on for us, so we can start integrating without enabling it. Is that correct?**

Yes, according to the Zoom Mail reference in the partner-built Zoom plugin for Claude: Pro accounts have Zoom Mail enabled by default. Business and Enterprise accounts are different, since they must enable it themselves. The reference lists three prerequisites in total for a Zoom Mail integration. The account has to be Zoom Workplace Pro, Standard Pro, Business or Enterprise. Zoom Mail has to be enabled on it. And an OAuth app with mail scopes has to exist. On a Pro account the first two are already met, so the OAuth app is the remaining piece to set up.